A cloud architect at an insurance software vendor runs Claude through Claude Platform on AWS. A colleague's curl snippet for looking up a flagged-message record points at `api.anthropic.com` with a bearer token, and she needs the form that matches her platform.

The record is a compliance review case: messages that Anthropic flagged and sent to the organization to review, listed by ID. On Claude Platform on AWS, the beta Get Review Case endpoint sits at a regional AWS host, and curl signs the request with AWS credentials through `--aws-sigv4`:

```bash
curl https://aws-external-anthropic.$AWS_REGION.api.aws/v1/compliance/review/cases/$CASE_ID \
    -H 'anthropic-version: 2026-10-21' \
    --aws-sigv4 "aws:amz:$AWS_REGION:aws-external-anthropic" \
    --user "$AWS_ACCESS_KEY_ID:$AWS_SECRET_ACCESS_KEY" \
    -H "x-amz-security-token: $AWS_SESSION_TOKEN" \
    -H "anthropic-workspace-id: $ANTHROPIC_AWS_WORKSPACE_ID"
```

She sets the region, access key, secret key, session token and workspace ID in those environment variables, and puts the case ID, of the form `rvc_...`, in `CASE_ID`.